**Q: In TypeScript I read `TaskCreateOutput` to get a new todo's ID. What's the equivalent in the Python Claude Agent SDK?**

In Python it's a plain dict with the same shape. Claude Code delivers a tool's structured output on the user message that carries its result, so the `UserMessage` holding the `TaskCreate` `ToolResultBlock` exposes it as `message.tool_use_result`:

```python
# {"task": {"id": ..., "subject": ..., "description": ...}}
task = (message.tool_use_result or {}).get("task") or {}
if task.get("id"):
    print(task["id"])
```

The new task's ID is `task["id"]`. Notice that the field belongs to the message, so pass `message.tool_use_result` along with the block to your handler. To know which `TaskCreate` call a result answers, match the block's `tool_use_id` against the `id` of the earlier `ToolUseBlock`.